With `MessageContentAggregator`, `CollectAsync` and two TryPick checks, Claude API C# SDK code prints text live and keeps the full message from a single request. The aggregator gathers events during the loop, the checks extract each text delta, and `aggregator.Message()` returns the finished `Message`. Here `parameters` is a `MessageCreateParams`.

```csharp
var aggregator = new MessageContentAggregator();
await foreach (RawMessageStreamEvent streamEvent in client.Messages.CreateStreaming(parameters).CollectAsync(aggregator))
{
    if (streamEvent.TryPickContentBlockDelta(out var delta) &&
        delta.Delta.TryPickText(out var text))
    {
        Console.Write(text.Text);
    }
}
Message message = aggregator.Message();
```